**Questions and answers: offers in the EU, Canada, Australia and Singapore under hiring-review**

These answers describe the hiring-review skill in Anthropic's employment-legal plugin. The legal statements are the skill's own summaries. "At-will" means that either party can terminate without cause or notice, subject to statutory exceptions.

**How does the skill describe termination in the EU?**
It says there is no at-will employment in the EU. Ending employment takes cause and notice, and often works council consultation or collective redundancy procedures as well.

**Is one offer letter form enough for all EU member states?**
The skill says requirements vary by member state. Notice periods and written particulars are nonetheless standard.

**What replaces at-will in Canada and Australia?**
For Canada, the skill lists common law reasonable notice, which can be months, together with ESA minimums and wrongful dismissal exposure. For Australia, it lists minimum notice periods under the Fair Work Act, unfair dismissal protections and the NES.

**What about Singapore?**
Singapore and other APAC jurisdictions are also described as having no at-will employment, with protections coming from the Employment Act and from contract.

**Which checklist items still apply to these letters?**
The at-will item is US only, but the others remain. Claude is told to check that contingencies are clear, including background check, reference, and right-to-work verification for the applicable jurisdiction (I-9 if the hire is in the US). It also confirms that start date, title, salary and reporting structure are stated, that any equity terms match the plan, and that an integration clause makes the letter the whole deal.

**Could other documents have to accompany the offer?**
Possibly. According to the skill, some jurisdictions require specific notices at offer or hire, for example under wage-notice statutes or as sick-leave notices. Claude is to research what is currently required and whether a template exists.